**Individuals and resale customers on one platform**

Mei's company has two lines of business. It sells a writing assistant to individuals, and it resells Claude access to other companies. When she registers customers with the Claude API, she needs to mark which is which.

The optional `access_type` body parameter of `POST /v1/user_profiles` records this. With `application`, the user profile represents an individual end-user of a product the platform builds on the API. New profiles get that value by default, so Mei can omit it for writing-assistant subscribers. With `passthrough`, the profile represents a company the platform resells Claude access to, so she sets it explicitly:

```json
{
  "access_type": "passthrough",
  "name": "Harbor Freight Analytics"
}
```

The returned `UserProfile` object includes `access_type`, except under the legacy `user-profiles-2026-03-24` beta header, where that field is absent.